`repository` is the only key to set under `gateway.image` and `tunnel.client.image` when a Helm install of the Claude Enterprise MCP tunnel stack uses a private registry. Setting nothing else there lets the digests in the chart apply. Your pull Secret goes in the `imagePullSecrets` list. One exception exists: images that you built for a forward proxy need `digest` set as well.

```yaml
gateway:
  image:
    repository: <your repository>
tunnel:
  client:
    image:
      repository: <your repository>
```